**Do our existing restrictions carry over if I leave the keys deployed?**

*We have permission, plugin and browser limits in our Claude Desktop cloud provider configuration. I plan to leave them in the policy, so they should still protect users in Claude Enterprise. Would Claude warn us if not?*

They mostly won't apply, and you won't be warned. While someone is working in Claude Enterprise, most cloud provider settings have no effect on them, and that includes permission limits, plugin limits and browser limits. Claude displays nothing about it, even when the keys remain deployed on the computer.

A few keys, such as `allowedWorkspaceFolders` set in the policy or profile, do still apply. For the rest, put replacements in place before you migrate.